**Q: I keep seeing an "OIDC Discovery Provider" mentioned for connecting SPIRE to the Claude API. What does it actually do?**

It is the bridge between a SPIRE trust domain and standard OIDC. The SPIRE OIDC Discovery Provider is a standalone helper that publishes two things: the discovery document at `/.well-known/openid-configuration`, and a JSON Web Key Set (JWKS) endpoint for the trust domain's JWT signing keys.

Once it is running, a JWT-SVID, the signed JWT that SPIRE issues to a workload, can be validated the way any other OIDC token is. For Anthropic's Workload Identity Federation (WIF), you register the provider's discovery URL as a federation issuer, and Anthropic fetches the signing keys through the discovery document.